**I maintain a wrapper library whose users call Claude through all sorts of providers, Microsoft Foundry included. Which backends should my compatibility table mark as supporting fine-grained tool streaming?**

Seven platforms offer it through the Messages API, each for all models:

- Claude API
- Amazon Bedrock
- Amazon Bedrock (bedrock-runtime)
- Claude Platform on AWS
- Claude Models on Google Cloud (Anthropic managed)
- Claude Models on Google Cloud (Google managed)
- Microsoft Foundry

Fine-grained tool streaming is enabled per user-defined tool by setting `eager_input_streaming` to `true` on a streaming request, and the tool's input then reaches the client as Claude writes it. Tell your users that this input is neither buffered nor validated on the server, so their code may receive partial or invalid JSON.